The Glean plugin is an entry in the Claude plugin marketplace on claude.com, where it can be added to Claude. It serves three uses. A person can search their company's knowledge with it, hold a chat with Glean Assistant, and discover and use the skills and connected tools that their organization has available.